**Q: Surely Claude Fable 5.2 knows about the most recent events, given that it has the highest price of the four models I'm comparing (Fable 5.2, Opus 5.6, Sonnet 5.6, Haiku 5.5)?**

Price doesn't track recency here. The figure to compare is the reliable knowledge cutoff, the date through which a model's knowledge is most extensive and reliable. Claude Opus 5.6 and Claude Sonnet 5.6 have a reliable knowledge cutoff of October 2026. For Claude Fable 5.2 and Claude Haiku 5.5 it is June 2026, four months earlier. If built-in knowledge of later 2026 matters to your application, Opus 5.6 and Sonnet 5.6 have the later date.